**Workflow and workflow run: two terms in Claude Managed Agents**

A *workflow* in Claude Managed Agents is a program that runs many agents in phases and combines their results. The agent writes it. A *workflow run* is the server's execution of that program, which happens in the background. Both terms come from dynamic workflows, released on October 9, 2026, in beta with the `managed-agents-2026-04-01` beta header. The feature suits work with many pieces, and reviewing hundreds of documents is a typical case.